**Claude Code before v2.1.208: Markdown tables rendered in full**

Versions of Claude Code earlier than v2.1.208 drew every row of a Markdown table in the terminal, however long the table was. As a result, resuming a session that contained a very large table could stall while Claude Code re-rendered it. Claude Code now displays only the first 200 rows of a table with more than 200 rows, followed by a `… N more rows not shown` line.